**Does the pipe between two programs protect them from each other?**

Ahmed is building a desktop coding assistant that launches helper programs as subprocesses. Because they talk only through standard input and output, he tells his team the helpers are contained.

This setup is the stdio transport of the Model Context Protocol (MCP), which most local MCP servers use. The client spawns the server as a subprocess, and the two communicate over stdin and stdout. It is not a sandbox.

The client and a stdio server share one trust domain and run side by side with the same privileges. By design, neither the protocol nor the MCP SDKs defend one against the other, and the SDKs assume full trust between stdio peers. A launched server already has code execution on the machine, so a transport has no boundary to enforce. Ahmed's host application must supply any isolation it promises.